**I'm designing a table to store Claude's daily artifact analytics. Which fields does every row have?**

The Claude API's Get Artifact Activity endpoint, `GET /v1/organizations/analytics/artifacts`, returns a `data` array in which each row describes one bucket and has five fields:

- `artifact_type` is the bucket's MIME type, or `other`.
- `is_shared` says whether the bucket's artifacts have ever been shared.
- `artifacts_created_count` is the number of artifacts created in the bucket on the requested day.
- `distinct_user_count` is the number of distinct users who created them that day.
- `published_artifacts_created_count` is how many of those artifacts have been published.

Fields such as `product`, `user_id` and `rbac_group_id` appear only when you group by that dimension, so make those columns optional.